The head of a corporate patent team is drawing up a list of what a new Claude plugin would give her staff. She needs to know what it connects to and which jobs it covers.

For the Patsnap IP Plugin, made by Patsnap, the list has one connector and seven skills. The connector is named Patsnap IP, and it connects to connect.patsnap.com. Each skill covers one kind of task:

- competitive-patent-analysis: one company's strongest technology directions
- ip-eou-investigation: third-party products that may use your own patents
- ip-fto-search: freedom-to-operate research
- ip-innovation-harvesting: turning R&D material into patentable ideas
- ip-novelty-search: checking whether an invention is new
- ip-portfolio-analysis: planning patent protection
- patent-search-report-reviewer: quality-checking existing search reports

With that list she can match each skill to the colleagues who do that work.